Djay Lee, CPO and co-founder of the consumer AI aggregator WRTN, said his company focuses on bridging the gap between early adopters of AI and the masses. Anthropic's case study on WRTN described that divide in South Korea. At one end were hyper-advanced users who spent hundreds of dollars weekly on AI interactions, chatting with AI characters for hours through open-source clients and their own API keys. At the other end were many people, particularly those over 40, who were unfamiliar with AI technology.